**Q: I'm new to .NET and want my MCP server to require OAuth tokens. What do I need in my project to get going in C#?**

Pair the MCP C# SDK with ASP.NET Core's JWT bearer authentication. The Model Context Protocol authorization guide builds its C# example this way on .NET 10: the bearer middleware validates access tokens, and the SDK package provides the MCP server. Its project file, `ProtectedMcpServer.csproj`, uses the web SDK and two packages:

```xml
<Project Sdk="Microsoft.NET.Sdk.Web">
  <PropertyGroup>
    <TargetFramework>net10.0</TargetFramework>
    <Nullable>enable</Nullable>
    <ImplicitUsings>enable</ImplicitUsings>
  </PropertyGroup>
  <ItemGroup>
    <PackageReference Include="Microsoft.AspNetCore.Authentication.JwtBearer" Version="10.0.14" />
    <PackageReference Include="ModelContextProtocol.AspNetCore" Version="2.4.0" />
  </ItemGroup>
</Project>
```

Put the server code in `Program.cs` and start it with `dotnet run`.